Pluto is the example company that Claude Academy uses to show how Claude Enterprise rollout decisions get owners. Its IT lead holds the Owner role, runs the identity provider and owns Structure & Identity. The AI Center of Excellence (CoE) lead owns Governance, while the IT lead holds the settings behind it. Spend belongs to the CFO's delegate. Visibility belongs to the risk lead for Payments & Trust, who answers for data risk under Pluto's financial regulation.